**Okay, apt finished installing Claude Desktop on my Debian laptop. How do I open it, and does Linux have some special login?**

You can open it in two ways: pick **Claude** in your application launcher, or start it from a terminal.

```bash
claude-desktop
```

Sign-in has nothing Linux-specific about it. The Claude desktop app on Linux, which is in beta, signs in the same way as the macOS and Windows apps. When it opens, sign in with your Anthropic account, using either a claude.ai subscription or your organization's SSO (single sign-on).